**Browser profile and account rules for `browser_toolset_20260801`**

`browser_toolset_20260801`, the Claude API's browser use tool, should operate a browser with a fresh profile that holds no credentials. Keep Claude isolated from sensitive data and sensitive actions as well, so that a prompt injection (manipulative text on a page) has little within reach. Some tasks can't avoid a logged-in session. For those, sign in with a dedicated low-privilege account, and continue to require human confirmation for any action that changes the account.